Structured outputs span the Opus family from `claude-opus-4-5-20251101` to `claude-opus-5-6`. On Claude Platform this stable feature makes a response follow a JSON schema supplied in the request. The five supported IDs between those two are `claude-opus-4-6`, `claude-opus-4-7`, `claude-opus-4-8`, `claude-opus-5` and `claude-opus-5-5`, which brings the number of Opus models that work with the feature to seven.